**My client called `resources/read` on a skill's `SKILL.md` and got the text back. That means the skill is now active, right?**

No. In the Model Context Protocol (MCP) Skills extension, reading `SKILL.md` through `resources/read` does not itself activate the skill. That call retrieves the file's contents, and loading the skill is a separate matter handled by the host application.

To load a skill, the host routes the read through its skill-loading path. That path verifies the content and applies any required user approval, and only then does it load the skill into the model's context. When you build a host, send reads that are meant to load a skill through this path instead of treating any successful read of `SKILL.md` as activation.